The Detroit Public Schools Community District was named by Anthropic on August 28, 2026 as the site of a pilot evaluation of Claude for Teachers, to take place that fall. Anthropic said it would work closely with teachers in the pilot to study the impact on educator wellbeing and practice.